Devon builds a chat helper for a chain of garden centers. The model behind it has no ability to open files, so he wonders how it could ever see the plant-care playbooks that his colleagues keep in folders.

Agent Skills, the open standard that packages instructions in a `SKILL.md` file per skill, works with both kinds of agent. If the model has file-reading capabilities, it can read `SKILL.md` files directly. If it does not, the agent developer gets the content to the model in one of two ways: by providing a dedicated tool, or by injecting the skill content into the prompt programmatically.

Since Devon's helper cannot read files, he chooses between those two routes. A colleague whose coding agent already reads files can let the model open `SKILL.md` itself.